About one in every 17 Australians is affected when individually rare genetic disorders are counted together. Every person's genome carries millions of DNA differences, and diagnosing a disease like cystic fibrosis or muscular dystrophy requires picking out the one or two changes that cause it. These figures were given by Professor Daniel MacArthur of the Centre for Population Genomics, a joint initiative of the Garvan Institute and the Murdoch Children's Research Institute, in a customer Q&A with Anthropic.